Two weeks before each contract comes up, Leila, an account manager, pieces together a picture of the customer's health and tries to guess who might leave. She has a seat at Anthropic's Agent SDK workshop and wants the exercise nearest to her job.

She should pick `account-intelligence/`, one of the breakouts under `02-breakouts` in the `anthropics/agent-sdk-workshop` repository. In a breakout, a participant builds an agent by choosing among pre-built tools and sub-agents and writing its instructions, and no code writing is involved. The `account-intelligence/` agent handles pre-renewal account review and churn risk detection, and the breakout suits people in sales ops, revenue or account management. Leila starts by learning the scenario and its mock data, runs the starting configuration with `./workshop breakout <name>`, and then changes one thing at a time in `config.py`.